To save typing, a developer on a school district's bus-routing project considers running `ant apply .` from the repository root to create his Claude Managed Agents resources. The repository is old and holds folders that other teams added.

That shortcut creates more than he intends. When `ant apply` receives `.` or any directory, it walks the directory and also creates whatever else looks like a resource. A Claude Code plugin's `agents/*.md` and `skills/*/SKILL.md` files are typical matches, and he may never have read them.

The fix is to name exactly the agent and environment files that he wrote:

```sh
ant apply --dry-run -v agents/routing.md environments/routing.yaml
ant apply agents/routing.md environments/routing.yaml
```

The dry run changes nothing and prints the whole plan, so anything unfamiliar in it is a reason to stop before applying.